**Q: I raised effort partway through a chat using a per-message setting, and I believed it would stick for the rest of the conversation. Then I compacted. What level am I running at now?**

If the message that set the level was among those summarized, the setting is gone. On-demand compaction on the Claude API (beta `compact-2026-09-04`) does not carry a per-message effort level into the `compaction` block.

From the request that adopts the block onward, turns run at the request's top-level `output_config.effort`. When you don't set that field, they run at the model's default effort. This lasts until a later message sets a level again. So to keep the higher effort, either set it at the top level or set it again on a message that comes after the block.